How many dependencies does a Maven-built Java service need for Claude in Microsoft Foundry? Two come from Anthropic, shown here at 3.27.0, the version in Anthropic's example:

```xml
<dependency>
    <groupId>com.anthropic</groupId>
    <artifactId>anthropic-java</artifactId>
    <version>3.27.0</version>
</dependency>
<dependency>
    <groupId>com.anthropic</groupId>
    <artifactId>anthropic-java-foundry</artifactId>
    <version>3.27.0</version>
</dependency>
```

The count rises to three when the service authenticates with Microsoft Entra ID. The extra entry is the Azure Identity library, taken at its latest Maven Central version under the coordinates `com.azure:azure-identity`.